A commercial lawyer is talking through a distribution agreement with Claude and remembers that her team handled a similar deal before. She would like to find it, see how the current request arose, and log the follow-up work, all without switching windows.

The Sandstone connector for Claude covers those three steps. Sandstone is a system that links a legal department's requests, documents, companies and people, and its connector appears on the Claude marketplace under the tagline "Find and manage legal requests." With it she can search past matters and agreements, pull up the history behind a request, and create or update work without leaving the conversation. Creating and updating depend on her allowing it when she connects. Sandstone's listing sums up the aim this way: "Every piece of past work becomes precedent, not an archive."